**Fields of a `tool_use` content block**

A `tool_use` block is the part of a Claude API response in which Claude requests a tool call. The Claude Cookbook calculator tool recipe (April 3, 2024, Python SDK) printed one for a division question:

```text
ContentBlockToolUse(id='toolu_01BfnN4LKp7oPRgmRzWeYdBG', input={'expression': '15910385 / 193053'}, name='calculator', type='tool_use')
```

It has four fields. `id` identifies this particular call, `name` says which tool to run, `input` is an object holding the arguments, and `type` is `'tool_use'`.